The status page for a cloud-kitchen network should show which Anthropic organization the backend is connected to. The Go developer assigned to it borrowed a teammate's Python line, `client.beta.organization.retrieve()`, capitalized the words, and went hunting for a method of that name.

Go names this one differently. In the Go SDK for Claude Platform, the Admin API's organization info call is `Get`:

```go
client.Beta.Organization.Get(ctx)
```

It corresponds to the REST request `GET /v1/organizations/me`, which Python exposes as `retrieve()` and the `ant` CLI as `ant beta:organization retrieve`. The Admin API manages the organization itself and sends no messages. It is in SDK releases from August 26, 2026 on, and the default client reads its credential from `ANTHROPIC_API_KEY` (such as an `sk-ant-admin...` key) or `ANTHROPIC_AUTH_TOKEN`.